**Ten single-status classes in the Ruby SDK**

`BadRequestError` (400), `AuthenticationError` (401), `PermissionDeniedError` (403), `NotFoundError` (404), `ConflictError` (409), `ContentTooLargeError` (413), `UnprocessableEntityError` (422), `RateLimitError` (429), `GatewayTimeoutError` (504) and `OverloadedError` (529) each rescue one HTTP status from the Claude API. The Ruby SDK defines all of them in the `Anthropic::Errors` module, and every name ends in `Error`. Since a class also rescues its subclasses, the narrower class belongs earlier in the list of `rescue` clauses.

```ruby
begin
  # Claude API call
rescue Anthropic::Errors::NotFoundError
  # 404
rescue Anthropic::Errors::ConflictError
  # 409
end
```